Beatriz, a school librarian, has been told that her organization finished its setup and that Claude can now look through her work mail and files. She doesn't know where to begin.

She needs to connect her own account to the Microsoft 365 connector:

1. Open the Connectors directory at claude.ai/customize/connectors.
2. Find **Microsoft 365**, select it to open its page, and select the button that connects the account, such as **Connect** or **Add**.
3. If asked which account to connect, choose **Personal account** or **Work or school account**. Beatriz picks the second and signs in with that account when prompted.

To check the result, she looks at her list of connectors at claude.ai/customize/connectors/yours once sign-in finishes and she is back in Claude. Microsoft 365 should be listed there with no **Connect** button.